After a team adds a plugin to its Claude Code bundle, such as `backend-standard`, a user whose marketplace isn't auto-updating can fetch the change by hand. The work happens in two places, a shell first and an open session second. The shell command updates the bundle, and the session command installs its newly added dependencies. In the shell, the user runs:

```bash
claude plugin update backend-standard
```

In the session, the user enters:

```text
/reload-plugins
```